After seeing a table of prospects in the Apollo plugin for Claude Code and Cowork, a user has five ways to continue. The leads can be created as Apollo contacts via `mcp__claude_ai_Apollo_MCP__apollo_contacts_create` with `run_dedupe: true`, enrolled through the sequence-load flow, or formatted as a CSV-style table. The user can also examine one company with `/apollo:company-intel` or adjust the filters and search again. Offering these choices is the seventh and last step of `/apollo:prospect`.